Writing error handling for a boat-charter booking assistant, a backend developer wants one clear message for marinas whose payment connection has been cut, and she needs to know which failures mean that.

The assistant is a Linked billing app (beta on the Claude API), where marinas link their organizations and pay for requests billed to them. Removing a test user ends each connection that person approved. New requests billing those organizations typically stop within about 10 seconds and are refused with `user_profile_billing_not_authorized`. A request that carries the ended connection's access token can get a `401 authentication_error` instead. Her handler should watch for both errors after a test user is removed, since matching only `user_profile_billing_not_authorized` would miss the requests that fail with the 401.